**Made a profile seconds ago, sent a request, got `storage_not_approved`. Bug?**

Probably just timing. On Claude Models on Google Cloud (Google managed) with Enterprise Frontier Safeguards (EFS, beta), `storage_not_approved` points to the end customer's user profile. A new profile can take a minute or more to reach Google Cloud, so a request sent immediately may fail.

Also check that the request names an active profile. The ID, which starts with `uprof_`, goes in the `anthropic-user-profile-id` header, and the Python SDK sets that header from `user_profile_id`. Retrieve the profile and confirm that `programs.efs.status` is `active`:

```python
client = anthropic.Anthropic()

profile = client.user_profiles.retrieve(profile_id)

print(profile.programs)
```

If it is active, wait a little and send the request again.